# Worked Example: Scopes for a Zoom Meeting Quality Report

Suppose a developer is building a report from Zoom's Dashboard and wants to map each API to one of the narrow classic OAuth scopes, the named permissions catalogued by the partner-built Zoom plugin for Claude in anthropics/knowledge-work-plugins. The report needs a meeting list, participant QoS (quality of service) summaries, meeting quality scores and a list of Zoom Rooms.

The meeting list and the summaries come first. List meetings and List meeting participants QoS Summary both appear under `dashboard_meetings:read:admin`, which views all users' meetings information on the Dashboard. The same scope lists Get meeting details, List meeting participants, Get meeting participant QoS, List meeting participants QoS, Get meeting sharing/recording details and Get post meeting feedback.

Quality scores are missing from that list. Get meeting quality scores turns up under `dashboard_home:read:admin`, described as "View overview of usage statistics for Meetings and Zoom Rooms". Its six other APIs are List client meeting satisfaction, List Zoom meetings client feedback, Get zoom meetings client feedback, List the client versions, Get issues of Zoom Rooms and Get top 25 Zoom Rooms with issues.

Although the home scope mentions Zoom Rooms, List Zoom Rooms is not among its APIs. That API is under `dashboard_zr:read:admin`, which views all users' Zoom Room usage statistics and information and also lists Get Zoom Rooms details and Get top 25 issues of Zoom Rooms.

The mapping ends with three narrow scopes:

```
dashboard_meetings:read:admin
dashboard_home:read:admin
dashboard_zr:read:admin
```